Diego leads a small game studio's tooling work and keeps three Claude Code sessions open: one on the level editor, one on the asset pipeline, one on build scripts. He would like a single helper that works across all three.

A subagent is the wrong tool for that goal. Subagents in Claude Code are specialized AI assistants that take on a side task in their own context window and return a summary, and they work within a single session. For work that spans several sessions, the approach to look at is running agents in parallel.

Subagents still help inside each of Diego's sessions. When the asset pipeline session needs to sift through import logs he won't reference again, a subagent can do that reading and hand back only the summary to that session's main conversation.